**Destinations to permit for claude.ai Team and Enterprise users**

Staff using claude.ai on a Team or Enterprise plan, Claude Console or the Claude API from a network with filtered outgoing traffic need these destinations allowed:

```text
160.79.104.0/23
153.61.224.0/22
2607:6bc0::/48
```

The last line is IPv6. Other hosts that supply resources to Claude Console and claude.ai aren't included, and the ranges have no bearing on API requests made through Claude Models on Google Cloud (Anthropic managed) or Claude Platform on AWS. Anthropic calls them its inbound IP addresses.